**I have a `SessionStart` hook with `"async": true` that prints project notes. It seems to run on resume, but Claude doesn't get the notes again. Why?**

Claude Code does run an async `SessionStart` hook each time the event fires. What it skips is the output: when the hook's `additionalContext` and `systemMessage` text is identical to what Claude last received from that same hook, Claude Code leaves it out. The skip doesn't apply if a synchronous `SessionStart` hook has added other text in the meantime.

Your notes get delivered again in two cases: when the text changes, and on the hook's next run after a compaction or a `/clear`. Versions earlier than v2.1.295 behaved differently and re-added the same text on every resume.